She has clicked back and forth through every screen of the Claude Console's **Connect workload** wizard, looking for a box to accept day-long tokens for her wedding-seating planner on Azure App Service. No such box exists. The **Microsoft Entra** tile creates the federation issuer, Anthropic's record of the Entra tenant, with `max_jwt_lifetime_seconds` at `7500` and offers no field for it during creation.

Her app uses a managed identity, whose tokens span up to 24 hours, so Workload Identity Federation needs `86400`. She finishes the wizard first and then takes one of two routes:

- Open the **Issuers** tab at `platform.claude.com/keys/workload-identity`, edit the issuer and raise the value to `86400`.
- Update the issuer through the Admin API.

Raising the limit also extends how long a leaked Entra token can be exchanged for Claude API access. Disabling the federation rule is the response to a leak.